A Go developer at a furniture retailer has a chat assistant that starts a fresh tool loop for each customer message. In his traces he can't tell which loops belong to the same chat, so he matches timestamps by hand.

The Anthropic SDK's OpenTelemetry support has an option for this. The Messages tool runner's span, `anthropic.messages.tool_runner`, sets `gen_ai.conversation.id` to the conversation ID that the application passes. Without the option, the attribute is absent.

The option is called `conversation_id`, with these forms in other languages:

- TypeScript, Java and PHP: `conversationId`
- C#: `ConversationId`
- Go: `option.WithOpenTelemetryConversationID()`

He passes the same chat ID through `option.WithOpenTelemetryConversationID()` for each loop in a chat, then filters on `gen_ai.conversation.id`. The runner's tool spans carry the passed ID in the same attribute.